A law firm running Claude Enterprise wants to stop staff from uploading documents marked Highly Confidential, and its developer assumes the screening server must download and parse every upload to do so. Inference hooks offer a lighter route. This feature, available only to Claude Enterprise organizations, holds what you choose to check until your AI security server returns an allow or deny verdict.

With file checks, which are in beta, the server receives a message called a file frame for each covered upload. It can decide from the file's Microsoft Purview sensitivity labels (MIP labels) alone. An Owner or Primary owner turns on **Check files** and leaves **Send file content** off, its default. In that state a file frame carries none of the file's bytes or text, and the developer's rule reads `file.sensitivity_labels.type` to pick a verdict.